# Troubleshooting: `resourceLinks` is missing or short in the Python Agent SDK

**Symptom.** An app built on the Claude Agent SDK for Python displays files returned by an MCP (Model Context Protocol) tool. It looks for `resourceLinks` in `UserMessage.tool_use_result` and finds no such key, or fewer links than the tool sent.

**Expected behavior.** When a tool on an external MCP server returns `resource_link` blocks, the `tool_use_result` dict gains a `resourceLinks` key. Its value is a list of dicts that use the keys of the TypeScript `SDKMcpResourceLink` type.

**Causes of a missing key**

1. *The SDK or CLI is too old.* The key needs Python Agent SDK 0.2.150 or later and Claude Code v2.1.257 or later. The CLI bundled with that SDK version already meets the Claude Code requirement.
2. *The tool runs in-process.* A tool defined with `tool()` never yields the key. The SDK turns its `resource_link` blocks into text before the result reaches the CLI.
3. *A subagent produced the result.* The CLI leaves the key out of subagent results.
4. *There were no links.* A result without links has no key at all.

**Causes of a short list.** The CLI keeps 50 links per result at most, and it adds no more once the list reaches 64 KiB of serialized JSON.

**A workaround to avoid.** Claude is given each link as a line of text in the tool result, which makes parsing that text tempting. For rendering an external server's files, read the structured key instead, and allow for its absence:

```python
if isinstance(message, UserMessage) and message.tool_use_result:
    for link in message.tool_use_result.get("resourceLinks", []):
        print(link)
```